The Mitratech Legal plugin, which connects Claude to Mitratech TeamConnect, lists its tools by name in the Claude marketplace. Four of them are `create_record`, `delete_record`, `create_matter_involved` and `change_project_phase`. Alongside these are record tools such as `get_record`, `get_record_subresource`, `get_record_categories`, `get_document_content` and `find_contact_identity`. These nine are only part of the plugin's full tool list.